# How to Draft a Roster for a Human-Agent Team

A roster lists a team's jobs and who handles each one. Claude Academy's course "Building Effective Human-Agent Teams" includes an exercise for drafting one with an AI's help, for a team in which people work alongside one shared AI agent.

**Step 1. Pick the project.** Name one that starts soon, along with the people on it.

**Step 2. Fill in the prompt.** Replace the bracketed text with your team members, what each is good at, the project and its deadline:

```text
Here's my team and a project we're starting: [team members and what each is good at; the project and its deadline]. Propose a roster for a human-agent team that includes one shared AI agent like you. For each job, say who leads (a named person or the agent) and who drafts or prepares. Add how often it runs and how the work gets checked.

Keep every decision that needs judgment with a person and say which ones those are. Finish with the one-sentence north star you think this team is working toward, so I can correct it.
```

**Step 3. Hold one job back.** Mark a job that you would not hand to an agent yet.

When the reply arrives, look for four details on every job: the lead, the drafter or preparer, the frequency, and the method of checking. The lead is either a named person or the agent. Confirm also that the decisions needing judgment are identified and sit with people. The closing sentence is the AI's guess at the north star, meaning the team's goal, and the prompt asks for it so that you can correct it.